The key shows as enabled and Anthropic's access is still in place, but a knitting-pattern helper keeps getting 400 responses from the Claude API saying its encryption key is disabled or revoked. The key is in AWS.

That detail leaves two more causes. With customer-managed encryption keys (CMEK), `cmek_key_disabled` means the key management service refused Anthropic's call, and after a disabled key and removed access, AWS KMS adds these, in this order:

1. The key policy lists workspaces but not the one making the request.
2. An IP condition blocks Anthropic's outbound IP addresses.

The developer prints the policy with `aws kms get-key-policy` and looks for her workspace among those listed. If it's there, she turns to any IP condition. After the fix, two limits apply when access returns.